**I read that self-hosted Managed Agents has an exception for zero data retention, so I assume HIPAA works the same way. Right?**

No, the two differ. Claude Managed Agents (beta) is not eligible for HIPAA, and that status applies to all Managed Agents sub-features. The endpoints covered are `/v1/agents`, `/v1/sessions` and `/v1/environments`. The exception you read about belongs to zero data retention (ZDR): Managed Agents is not eligible for ZDR, except for self-hosted Managed Agents under Legacy ZDR. The HIPAA status carries no matching carve-out, so no sub-feature of Managed Agents is HIPAA eligible, whether you define the agent in the Claude Console's agent builder or through the API.